Finding a piece of code in Anthropic's Rust SDK is usually direct, because a module's path matches the path of its file. Stream types break the pattern: they are public in `streaming`, while their files are in `src/helpers/messages` and their beta aliases are in `src/helpers/streams.rs`. Code used by more than one helper is found in `src/helpers/internal/`. For a feature still in beta, the helper is under `helpers::beta`, and where a stable twin exists the name is the twin's with `Beta` added, which is how `BetaMessageStream` is named.